**Waiting on a person, not turned down**

A release manager named Henrik sees **Policy hold** next to one finding in the validation report for his team's event-planning plugin. He starts drafting a message telling the team that the plugin was rejected.

He can delete the draft, because a hold isn't a rejection. In the Claude plugin directory's developer portal, **Policy hold** marks the result called "Held for a reviewer". Henrik can submit the plugin, and an Anthropic reviewer reads the held version before it can go live.

He should tell the team one more thing. The scan, which runs after submission on each new commit that the directory picks up from the followed branch or tag, can raise the same hold again on each new version. A later update may therefore wait for a reviewer too.